Explicit user permission, granted through macOS security prompts, is a stated requirement of a Claude marketplace extension for creating, reading, updating and listing notes in the macOS Notes app. Its entry also says that it works through macOS automation features. There is a mismatch in the wording: the entry identifies Messages and Contacts as what the prompts guard, and says the automation interacts with the Messages app, while the extension's described purpose concerns Notes. The entry in question is the one for Read and Write Apple Notes on claude.com.